**Q: Which Claude Desktop policies point Cowork at our EDR sensor, and does anything get installed if I skip them?**

Two string keys handle running your EDR sensor in Claude Cowork, and neither is set by default. `coworkEDRIntegration` (beta) holds the full path of your EDR vendor's signed sensor package on the user's computer. If that key isn't set, no package is installed. `coworkEDRIntegrationVendor` holds your EDR vendor's ID, which is written in lowercase.

Both belong to the Claude Desktop system policies that administrators on Team or Enterprise plans deploy. On Windows, set them at the machine level, under `HKEY_LOCAL_MACHINE\SOFTWARE\Policies\Claude`. Once that registry key holds any value, Claude Desktop no longer reads policies from `HKEY_CURRENT_USER\SOFTWARE\Policies\Claude`.